**Honestly, a separate agent object in Claude Managed Agents feels like ceremony. I could create a new agent each run with whatever prompt I want. What would I lose?**

You would lose versioning, which is the reason Claude Managed Agents (beta) keeps agents apart from sessions. An agent is a saved config whose changes create immutable versions, and each session pins to one version when it is created. Three abilities come from that arrangement:

- Iteration: you can tweak the prompt or add a tool without breaking sessions that are already running.
- Rollback: you can return to an earlier version if a change regresses.
- Comparison: you can A/B test versions side by side.

None of the three works if you call `agents.create()` fresh on every run. Create one agent, reuse its ID, and update it when you want different behavior.